**Claude as a low-cost, fast route to content moderation**

Claude, Anthropic's large language model, can serve as the engine that moderates user-generated content in an application. One reason to choose it is implementation cost: a sophisticated moderation system built on Claude becomes operational in significantly less time, and at a much lower cost, than the alternatives. Traditional machine learning (ML) methods call for significant engineering resources, ML expertise and spending on infrastructure. Human moderation systems are more expensive still.